Someone newly hired to build risk models at a brokerage has an hour to spare and is deciding whether a session on AI-assisted development covers his area or only general programming. He also sits near the trading and compliance teams and would share anything relevant with them.

The topic list for Anthropic's webinar "Claude Code in Financial Services: From Analyzing Data to Modernizing Legacy Systems" answers him. Under the heading of financial services best practices, the webinar covers workflows in three areas: trading data analysis, risk modeling, and regulatory compliance. Anthropic calls these workflows proven. Risk modeling is his own field, and the other two correspond to his neighbors' work, so all three groups have a reason to watch. The webinar is offered on demand.